Paying 4.3 times what Claude Sonnet 5.5 costs produced no measurable score gain in one Anthropic research test, and paying 2.9 times what Claude Opus 5.5 costs produced a score 1.9 points below it. The expensive model in both comparisons was Claude Fable 5.2, on 44 DeepResearch Bench II tasks at default effort on the Messages API. Relative to Claude Fable 5.1, it was 20% to 61% cheaper at each effort level but 4.7 to 7.0 points weaker. A higher price does not guarantee quality, so test on your own workload.